Ravi's script loops over a spreadsheet of subsidiaries and fetches a plugin marketplace for each. Some rows come back with a 400 and others with a 404. His key has the `read:org_audit` scope and was created for all linked organizations of his Claude Enterprise parent organization.

The script calls Get Plugin Marketplace (`GET /v1/organizations/plugin_marketplaces/{marketplace_id}`) in the Claude API, and passes `organization_id`, the query parameter that selects a child organization to read. The two status codes point to different problems with that value. A 400 is returned when it is neither an organization UUID nor an `org_`-prefixed ID, so Ravi should look for rows holding a company name or other free text. A 404 is returned when the organization is not a child of the key's parent, or when the Plugins API is not available there. That API excludes Claude Console organizations and those with HIPAA readiness enabled.